**Inventory worksheet: one Claude Enterprise MCP tunnel, five places to look**

When a compromise response calls for a tunnel check, the engineer who runs the stack lists the certificate authorities (CAs) that should be on the MCP tunnel. This worksheet shows the list for an example tunnel in Claude Enterprise.

| Where | How it is targeted | Printed | Entry on the list |
| --- | --- | --- | --- |
| Helm install, running | Its own name and cluster context | Fingerprint A | A |
| Helm install, same cluster | Its own name and cluster context | Fingerprint B | B |
| Docker Compose install, stopped | Its own deployment directory | Fingerprint C | C |
| Host added to that Docker Compose install | Uses its first host's CA | Not applicable | C |
| Docker Compose install that once connected | Its own deployment directory | Nothing | Old fingerprint from records |

Sharing a cluster doesn't excuse the second row, and being stopped doesn't excuse the third: each install gets its fingerprint printed.

The last row shows one of two cases in which the engineer, with the Owner's help, adds an old fingerprint from records. An install that has ever connected to the tunnel prints nothing, or prints a fingerprint that an Owner doesn't find under **Certificates**. The other case arises when a CA replacement failed or isn't finished, or a CA was lost, and a proxy, including one on an added host, might still serve the old server certificate.

The finished list goes to the Owner, who compares it with **Certificates** on the tunnel's page and checks each token.